**What do I pass as `group_by` to get cost per tag value, counting chats and sessions too? And is `claude_apps` a placeholder for my app's name?**

Group by `tags.claude_apps[cost_code]`. The part to replace is `cost_code`: put your organization's own tag key there, and everywhere else it appears in your code. `claude_apps` is a literal and must stay exactly as written.

In the Python SDK, the argument to `client.beta.organization.analytics.cost.list` for a tag key named `cost_code` is:

```python
group_by=["tags.claude_apps[cost_code]"]
```

With this grouping, the Usage and Cost Analytics API returns cost for each tag value across claude.ai projects, chats, and Claude Code and Cowork sessions. These reports are in beta for eligible Claude Enterprise organizations.